REFERENCE.md in the applying-brand-guidelines custom skill is a sample brand guidelines reference written for Acme Corporation, a made-up company. The skill lives at `skills/custom_skills/applying-brand-guidelines` in Anthropic's claude-cookbooks GitHub repository. The file opens with a quick reference card and continues through color codes, document templates, accessibility standards, file naming conventions, common mistakes, department-specific rules and international formats for dates and currency. It ends with a version history and contact details for the brand team.